Two entries turn up for the same technician at a small IT repair shop: one runs from 9 AM to 1 PM and another from noon to 4 PM on the same date. The office manager asks whether the assistant will simply combine them into a single seven-hour block.

It will not, under the payroll-prep skill in Anthropic's Small Business plugin. While converting timesheet hours into one row per person per day, Claude is instructed that overlapping entries for one person "are never merged automatically". They are flagged instead. The skill lists this among the rules that keep the normalized timesheet honest.

For the repair shop, the noon-to-1 PM overlap is raised as a flag on that technician's day, so the manager sees the conflict and the two entries remain unmerged.